A pull request for an autonomous audiobook-chapter indexer sets the model to `claude-mythos-5-1`. The reviewer, who has only ever seen Opus, Sonnet and Haiku names, flags it as a probable typo and asks for a "real" ID.

The ID is valid for Claude Managed Agents, Anthropic's beta feature for autonomous agents. Its supported models include Fable and Mythos names at three matching version levels, plus one preview:

- `claude-fable-5-2` and `claude-mythos-5-2`
- `claude-fable-5-1` and `claude-mythos-5-1`
- `claude-fable-5` and `claude-mythos-5`
- `claude-mythos-preview`

The preview entry is a Mythos ID and has no version number in its name. Since `claude-mythos-5-1` is among these seven, the author can keep it as the `model` value in the Python SDK's `client.beta.agents.create` call, and the reviewer can withdraw the objection.